Three kinds of value can come back when PHP code reads Claude's structured output: your typed model instance, `null`, or an error array. Only the first means parsing succeeded, so field access belongs inside a type guard.

```php
// request used outputConfig: ['format' => Order::class]
$order = $message->parsedOutput();
if ($order instanceof Order) {
    echo $order->item;
} else {
    var_dump($order); // null or an error array
}
```

Here `Order` is your `StructuredOutputModel` class with a `public string $item` property. The Claude PHP SDK method that produces these values is `parsedOutput()`.